The "hot 30" rule is the name that the memory-management skill in Anthropic's productivity plugin (anthropics/knowledge-work-plugins) gives to its size limit for CLAUDE.md, the working-memory file Claude checks first. The file is to stay under about 100 lines. It carries the top ~30 frequent contacts and the ~30 most common acronyms and terms. Among projects, it lists only the active ones.